**Must "so far" be removed when a job's outcome is merged in?**

It can stay when the block is a late result, since the Claude API informs Claude of that result's `status`. The case arises when an application drops a Claude response and the last `user` message already carries partial output for an async tool call. The application writes one block with the earlier output plus the newer output and gives it the newer result's `status`, be that running or final. Overwriting without the earlier text would discard what the progress update reported.